**No MDM here. JSON shape for Claude Desktop model pricing?**

The pricing keys arrived in Claude Desktop v1.37937.0 (2026-08-25). In that release, the JSON form for non-MDM users and for bootstrap remote configuration nested them under `models` and then `pricing`:

```json
{
  "models": {
    "pricing": {
      "enabled": "<boolean>",
      "multiplier": "<number>",
      "models": [
        {
          "name": "<string>",
          "inputPerMtok": "<number>",
          "outputPerMtok": "<number>",
          "cacheReadPerMtok": "<number>",
          "cacheWritePerMtok": "<number>"
        }
      ]
    }
  }
}
```

The angle-bracket values are type placeholders. `enabled` corresponds to the MDM key `inferenceModelPricingEnabled`, `multiplier` to `inferenceModelPricingMultiplier`, and the inner `models` array to `inferenceModelPricing`. Each array entry had a string `name` and four numeric per-Mtok rates: input, output, cache read and cache write.